**Covering 20, 30, or 45 minutes of thinking**

Suppose a model's only upstream on a Claude apps gateway is `provider: anthropic`, and Claude Code turns fail after long thinking. Verify first that a stream idle timeout is responsible, using a log from `claude --debug-file ./claude-debug.txt`. After that, match your longest thinking pause to a number: the default lasts about 20 minutes, `900000` about 30, and `1800000` about 45. A 40-minute pause, for example, needs `1800000` from this list. The chosen number becomes the value of `CLAUDE_STREAM_IDLE_TIMEOUT_MS` in a `gateway.yaml` policy.